`parse()`, reached as `client.messages.parse()`, is the Anthropic Python SDK method for schema-driven extraction with structured outputs, the Claude Platform feature that makes a response follow a JSON schema. It has an entry point and an exit point for the data's shape. A Pydantic model enters through `output_format`, and the extracted data is read from `parsed_output` on the response.

```python
import anthropic
from pydantic import BaseModel

class Invoice(BaseModel):
    customer_name: str

client = anthropic.Anthropic()
response = client.messages.parse(
    model="claude-opus-5-6",
    max_tokens=4096,
    output_format=Invoice,
    messages=[{"role": "user", "content": "Extract invoice data from: Customer: Acme Corp"}],
)
print(response.parsed_output)
```